**Why bother normalizing Claude's coordinates instead of converting straight to pixels?**

*Experienced with imaging, and the 0-to-1 step looks redundant.*

Relative coordinates work with whatever surface you act on. After you divide Claude's pixel position by the dimensions of the resized image it processed, you hold values in [0, 1]. Multiply them by a target's width and height, and you have the point on the original image, on a full-resolution scan, or on a screen.

```python
target_x = rel_x * target_width
target_y = rel_y * target_height
```

Screens can need one more step. On HiDPI displays, where screenshot pixels differ from the logical coordinates used to act on the screen, also divide by the display scale factor:

```python
logical_x = target_x / scale_factor
logical_y = target_y / scale_factor
```